Upgrading an Anthropic SDK or the `ant` CLI can change what the Admin API returns, and watching for failed requests won't reveal it. Responses for API keys, rate limits, Claude Enterprise Analytics, and RBAC (role-based access control) groups, group members and roles simply stop including some older fields. Code should switch to the replacements, for instance `role_ids` for `roles` or `group.type` for `group_type`. The change belongs to API version `2026-10-21`, the default in newer releases.